At most 100 workspace IDs (`wrkspc_...`), in any order, can be listed when you choose which workspaces an Anthropic OpenTelemetry destination covers. An empty list means opposite things depending on where it sits: an inclusion list with no IDs covers nothing, while an exclusion list with no IDs covers every workspace. The list is the `workspace_ids` set, accepted by the `include` and `exclude` blocks. Together with `all`, those are the three optional blocks of `workspaces` on the Anthropic Terraform provider's `anthropic_telemetry_destination` resource.

```terraform
workspaces = { exclude = { workspace_ids = ["wrkspc_..."] } }
```